# How to Roll Out AI the Way Quantium Did

Quantium, a data analytics and AI consulting company, adopted Claude under a company-wide commitment it calls "ALL IN on AI." The commitment puts AI at the center of all the company's work and reaches beyond products: everyone is meant to use AI each day, staff receive training, and adoption has clear goals. Anthropic's case study describes four parts of Quantium's implementation strategy, written here as steps.

1. **State the expectation.** Quantium set "every person, every day, powered by AI" as its standard, and its leaders actively demonstrated useful AI applications.
2. **Write practical guardrails.** The company's guidelines were created to enable AI use rather than restrict it.
3. **Build skills.** Quantium introduced a capability program that blended hands-on practice with educational programs and tutorials.
4. **Develop use cases within each unit.** Every business unit was encouraged to develop specific AI applications that improve its core workflows, and teams were encouraged to experiment and innovate within their own domains.

Two tools that Quantium built show what purpose-made applications looked like at the company. The first is an AI system that helps write business proposals and bid responses, which the case study says reduced work time by up to 90%. The second is a set of "digital twins," AI counterparts of Quantium's leadership team. Team members get consistent feedback from these twins before they present work to executives, which lets senior leaders scale their coaching across the organization.